The tax-season-organizer skill in Anthropic's Small Business plugin does not apply the QBI (qualified business income) deduction in its quarterly estimate example. Instead, the deduction is named in the summary's assumptions, which are marked for review with an accountant. The entry describes the QBI deduction as up to 20% and notes that it could reduce federal tax significantly, so the example's USD 29,033 federal estimate is calculated without it.